**Red and yellow flags compared in a sample SaaS contract review**

In its worked SaaS example, the contract-review skill of Anthropic's Small Business plugin raises four flags on a made-up vendor agreement for a small consulting firm. Red flags are terms to push back on before signing, and yellow flags are terms to negotiate if possible.

| Clause | Level | Risk that the example names |
|---|---|---|
| Vendor liability limited to fees paid in the three months before the claim | Red | After a vendor data breach exposing client data, recovery stops at that small sum whatever the actual damages. |
| Automatic renewal unless written notice is given at least 60 days before the term ends | Red | Missing the window commits the customer to another year. |
| License for the vendor to use, process and analyze Customer Data to improve its products | Yellow | It can cover client project data and may conflict with client confidentiality obligations. |
| Vendor may terminate immediately on the customer's material breach | Yellow | There is no chance to fix the breach, "material" is undefined, and data access could be lost mid-project. |

The example describes the three-month cap as inadequate for a consulting firm that handles client information. For the renewal clause it offers several remedies: a 30-day opt-out, a reminder obligation on the vendor, or, alternatively, putting the opt-out deadline on the calendar right away.

Each yellow flag gets a single recommended change. The data license should be narrowed to aggregated, de-identified data, expressly excluding anything that identifies the customer's clients or projects. The termination clause should gain a 15-day cure period, meaning time to fix the breach, after written notice.